Starting a vulnerability scan without building an agent or writing an API integration takes a few steps for a Claude Enterprise organization. First, an admin turns the feature on in the admin console. A user then goes to claude.ai/security or uses the sidebar in Claude.ai, picks a repository or narrows the scope to one directory or branch, and begins the scan. This is the setup for Anthropic's Claude Security public beta.